A tool that is helpful but rarely essential can still have enormous cumulative impact through extreme breadth of use, in the assessment of the Optimization Function Selection skill from Anthropic's bio-research plugin. Its illustration earns just LOW-MEDIUM for how critical it is but VERY HIGH for how widely it is used, since virtually all molecular biologists use it. The suggested description, "Enables rapid sequence comparison across all biological databases", refers to BLAST, which the skill evaluates under the technology development framework.